**What telemetry, update checks, and usage analytics have in common**

Telemetry sent by Claude Desktop on third-party (3P), whether the essential or the non-essential kind is on, includes an organization ID and a random device identifier. Update checks on macOS and Windows transmit the same identifier, and they keep doing so until an administrator turns off auto-updates. It also appears in usage analytics reports when the deployment uses the Enterprise Admin Console. The value that Anthropic receives in each case is the one stored in the `ant-did` file.